**What a Claude Code subagent runs with**

A Claude Code subagent, a specialized AI assistant that takes on a delegated task, runs in its own context window. It has a custom system prompt, specific tool access, and your permission rules. A subagent also sends its own requests, and those requests count toward the same usage limits as your main conversation. The context window is separate, but the usage limits are shared.